A junior analyst at a hedge fund spends most afternoons copying numbers out of documents, building out projections, and checking formulas cell by cell. She wants to know whether people with similar workloads have found that AI frees up meaningful time.

Users of Shortcut, the AI-powered spreadsheet tool built by Fundamental Research Labs on Claude, have reported that it does. According to Anthropic's case study of the company, users report saving multiple hours per day on tasks like financial model buildouts, data extraction, and formula auditing. Those three examples match the analyst's afternoons closely. The claim is what Shortcut's users themselves report, and the case study states it as "multiple hours per day" rather than as an exact figure.